**Worked Example: A First Run on a Machine Without `python`**

A developer wants to run the Promptfoo evaluation in the Text-to-SQL with Claude cookbook, part of Anthropic's claude-cookbooks repository. Promptfoo is the tool that runs the cookbook's test cases. Her machine has an executable named `python3.11` in its PATH, but no binary named `python`.

She does not run `npx promptfoo@latest init`, since an initialized `promptfooconfig.yaml` already exists in the `evaluation` directory. Her first action is to set the key for Anthropic's API. Had she selected other providers, she would set whatever keys they require.

```
export ANTHROPIC_API_KEY=YOUR_API_KEY
```

She then uses `cd` to enter the `evaluation` directory and starts the run:

```
npx promptfoo@latest eval -c promptfooconfig.yaml --output ../data/results.csv
```

The error "python: command not found" appears. The cause is promptfoo's default behavior: it runs `python` in the shell, so that name has to point to the appropriate executable, and on her machine no such binary is present.

The fix is the `PROMPTFOO_PYTHON` environment variable, which overrides the Python binary that promptfoo uses. Because `python3.11` is already in her PATH, the executable's name is enough:

```
export PROMPTFOO_PYTHON=python3.11
```

The variable also accepts a path, so a value such as `/path/to/python3.11` would be the alternative. With the override set, she runs the same `eval` command again.